The Event Handling Pattern example for the Zoom Video SDK on React Native, part of the partner-built Zoom plugin for Claude, gives a reason for building a minimal UI made of one custom session screen. In its words, this UI "gives fast validation of core media and event paths without relying on sample navigation complexity." The screen it describes has join/leave actions, local and device controls, remote video tiles and a timestamped event log panel.